**How to verify bootstrap sign-in before a Claude Desktop rollout**

Run these checks on a test device that points at your bootstrap server, the HTTPS endpoint named in `bootstrapUrl` that authenticates users and returns their Claude Desktop configuration.

1. **Identify the sign-in mode.** With `bootstrapOidc` set, the user's token from a browser sign-in at your OpenID Connect provider is sent to the server as a Bearer token. With it unset, the sign-in uses a device code on the bootstrap server's own origin.

2. **For device-code mode, compare origins.** The `verification_uri` has to be on the same origin as `bootstrapUrl`. If the browser lands on your identity provider's device page when you expected yours, federate behind a page of your own.

3. **For Entra ID, confirm the Application ID URI.** It is set under **Expose an API** in the app registration. A missing URI is the likely reason for `AADSTS500011` ("resource principal not found").

4. **For Entra ID, align token versions.** Set the registration's accepted-token-version to `2` in the Manifest, or make your server accept v2 forms and also v1 forms (`sts.windows.net` / `api://CLIENT_ID`). With the version at its default and neither fix in place, the server may log `unexpected "iss"` or `unexpected "aud"` for a valid token.

5. **Sign in and watch the app.** If the browser reports success but Claude Desktop asks again at once, find the status code your server returned. On `401`, check the `aud` (audience) match: the requested scope must yield a token whose audience the server validates. On `403`, authentication worked, but the account is outside the entitled group or role.